Radix Underwriting is a plugin listed in the Claude marketplace. It provides skills for the Radix Underwriting MCP server (MCP stands for Model Context Protocol), and the connection to that server is bundled with the plugin. The marketplace listing describes it in one line: "Skills for the Radix Underwriting MCP server, with the server connection bundled." The listing also carries an "Add to Claude" link.